**`distinct_user_count`**

`distinct_user_count` is a number on each row of the Claude API's Get Connector Usage endpoint, `GET /v1/organizations/analytics/connectors`. For a single-day request it gives the distinct users who used the connector on that day. In date-range mode, set with `starting_date` and optionally `ending_date`, it is recomputed as an exact distinct count over the whole window and is never a sum of the per-day values. The endpoint serves organizations on a Claude Enterprise plan and needs an API key with the `read:analytics` scope.